`text_editor_20250728` is the only version of the text editor tool that Claude Opus 5.6 accepts. It must be declared with the name `str_replace_based_edit_tool`. Code moving from Claude Opus 4.1 replaces its earlier entry and removes anything that uses the `undo_edit` command. The change in Python:

```python
# Before
tools = [{"type": "text_editor_20250124", "name": "str_replace_editor"}]

# After
tools = [{"type": "text_editor_20250728", "name": "str_replace_based_edit_tool"}]
```